**Q: Am I right that the Claude Messages API refuses to compact a conversation if the assistant's last turn is only partway done?**

You are. When a compaction request ends on an `assistant` turn that is not finished, the Claude Messages API returns HTTP 400 with `error_code: "compaction_incomplete_turn"`. A second error covers a different problem with the conversation you send: `compaction_nothing_to_summarize`, also HTTP 400, comes back when `messages` holds no `user` or `assistant` content to summarize or adopt. The first code points at how the request ends, and the second points at the absence of `user` or `assistant` content in `messages`.